**Q: Computer toolset without toolRunner in the TypeScript SDK: possible?**

Yes. In the Anthropic TypeScript SDK (beta), take `desktop`, an instance of your `BetaAbstractComputerToolset20260801` subclass, and pass `desktop.toJSON()` in the `tools` of `client.beta.messages.create()`. In the reply (`message` below), the computer calls are the `tool_use` blocks whose `toolset_name` equals `desktop.toolsetName`. Answer each with `desktop.toolResult(toolUse)`. A refusal or failure comes back as an `is_error` result, and after that your loop must not run the turn's later computer actions:

```ts
const content = 'Not executed: an earlier computer action in this turn failed.';
const results: Anthropic.Beta.BetaToolResultBlockParam[] = [];
for (const use of message.content) {
  if (use.type !== 'tool_use' || use.toolset_name !== desktop.toolsetName) continue;
  const { id: tool_use_id, toolset_name } = use;
  if (!results[results.length - 1]?.is_error) results.push(await desktop.toolResult(use));
  else results.push({ type: 'tool_result', tool_use_id, toolset_name, is_error: true, content });
}
```